`uv run client.py` starts the Python tutorial client for the Model Context Protocol (MCP), and what follows it on the command line is the command that starts the MCP server:

```bash
uv run client.py uv --directory /path/to/server run server.py # Python server
uv run client.py node /path/to/build/index.js # Node.js server
```

The client then does three things in order. It starts the server and connects to it, it lists the available tools, and it opens an interactive chat session in which you enter queries, see tool executions and get responses from Claude.